**Does applying the unified HIPAA configuration automatically put Cowork, cloud sessions, and the rest under our BAA?**

Not by itself. With the configuration applied to a Claude Enterprise organization, the Business Associate Agreement (BAA) covers each of these only when an Owner has it on:

- Local Claude Code sessions in the Code tab of Claude Desktop: Desktop is on.
- Cowork (local mode): Cowork is on, with a BAA accepted after December 2, 2025.
- Unified Claude, which combines chat and Cowork: Chat and Cowork unified is on.
- Claude Code cloud sessions: cloud sessions are on.
- Remote Control: it's on.
- Scheduled tasks in the cloud: they're on, after unified Claude.